The tool search tool, which runs on Anthropic's infrastructure as a Claude API server tool, offers two search algorithms released together: `tool_search_tool_regex_20251119` and `tool_search_tool_bm25_20251119`. They are variants, not successive versions, so neither supersedes the other. Each `type` also has an undated alias, `tool_search_tool_regex` and `tool_search_tool_bm25`, and an alias resolves to the latest dated version.